**What a Contributor Does and Does Not Promise Under the Anthropic Terraform CLA**

The repository anthropics/terraform-provider-anthropic holds the Anthropic Terraform provider, which manages an Anthropic organization and Claude Managed Agents resources as code. Its file CLA.md contains the Individual Contributor License Agreement v2.2, a contributor license agreement (CLA) between each contributor and Anthropic, PBC. The agreement uses "Contribution" for an original work of authorship, including modifications or additions to an existing work, that a contributor intentionally submits to Anthropic for inclusion in, or documentation of, its products.

Section 6, titled Support and Warranties, limits what a contributor owes in two ways. The first concerns support. Contributors are not expected to support their Contributions except to the extent that they wish to, and the agreement names three options: "You may provide support for free, for a fee, or not at all."

The second limit concerns warranties. A Contribution is provided on an "AS IS" basis, without warranties or conditions of any kind, whether express or implied. The agreement names title, non-infringement, merchantability and fitness for a particular purpose, and it says that this list is without limitation. The disclaimer is conditional: it holds unless applicable law requires otherwise or something different has been agreed to in writing.

Section 8, titled Notification, sets a duty that the contributor does take on. Earlier in the agreement a contributor makes representations, for instance that they are legally entitled to grant the license and that each Contribution is their original creation. Under section 8, the contributor agrees to notify Anthropic, PBC of any facts or circumstances they become aware of that would make these representations inaccurate in any respect.